# Vault access on Claude Models on Google Cloud (Anthropic managed): questions and answers

Vaults hold credentials, and Google Cloud IAM decides who can act on them. The predefined roles are `roles/claude.admin` (Admin), `roles/claude.user` (User) and `roles/claude.viewer` (Viewer).

**How many vault permissions exist, and who has them?**
There are seven. `vaults.get` and `vaults.list` come with all three roles. The remaining five, `vaults.create`, `vaults.update`, `vaults.archive`, `vaults.delete` and `vaults.verify`, come with Admin and User.

**Which routes create and delete a vault?**
`POST /v1/vaults` is authorized by `vaults.create`, and `DELETE /v1/vaults/{vault_id}` by `vaults.delete`.

**Can a Viewer see what is in a vault?**
Yes, in part. `vaults.get` allows listing with `GET /v1/vaults/{vault_id}/credentials` and reading one entry with `GET /v1/vaults/{vault_id}/credentials/{credential_id}`.

**Does that reveal the secrets?**
No. Claude Models on Google Cloud (Anthropic managed) never sends back a credential's secret fields.

**Can a Viewer check a stored MCP OAuth credential?**
No. The check runs through `POST /v1/vaults/{vault_id}/credentials/{credential_id}/mcp_oauth_validate` and requires `vaults.verify`, which only Admin and User hold. A caller with just Viewer gets an HTTP 403 error from Google Cloud on that route.

**Where is the role assigned?**
Grant it on the Google Cloud project. The permissions come from the `claude.googleapis.com` service.